**Q: How long does the fake deploy take in the Claude Managed Agents async tools tutorial, and does the timing affect what I see?**

Two seconds, and yes. The Python program uses this stand-in for real deployment code:

```python
def run_deploy(tool_input: dict[str, object]) -> str:
    time.sleep(2)
    if "branch" not in tool_input:
        raise ValueError("branch is required")
    return "Deployed to staging."
```

Async tools let the client message the agent while a custom tool is running, so the program starts the deploy in the background and immediately asks the `claude-opus-5-6` agent for a release note. With such a short sleep, the stand-in can finish before the agent has written the draft. To give the draft room to come first, change the sleep to 60 seconds and rerun with a new session. Managed Agents is in beta (`managed-agents-2026-04-01`).